Mei, a security engineer at a publishing house, typed `https://identity.anthropic.com` into her gateway's verifier as the trusted token issuer. It looked complete to her, yet the gateway now turns away every request from Claude, and the console's connection check fails too.

For Claude Tag's federated agent access, the issuer must be exactly:

```
https://identity.anthropic.com/agents
```

The `/agents` path is part of the value. A verifier set to any other issuer rejects every token, including the one that the connection check sends. That covers the bare host Mei entered, a different path, and even the correct address with a trailing slash added. She fixes this check by replacing her setting with the full value, path included and with no slash at the end.